**Authorizing a GitHub CLI login for a SAML organization so Claude Code setup can continue**

To get Claude Code's `/install-github-app` wizard past an organization that enforces SAML single sign-on, your GitHub CLI login needs to be re-authorized with two scopes, `repo` and `workflow`, and approved for that organization at GitHub's single sign-on prompt. One command starts this:

```bash
gh auth refresh -h github.com -s repo,workflow
```

Afterward, rerun `/install-github-app`. These steps resolve the wizard's warning `Single sign-on authorization needed` for a GitHub CLI login; users who authenticate with a personal access token in `GH_TOKEN` authorize that token on GitHub's token settings page.